**No keychain for the MCP Inspector: encrypt, or stay off disk**

Someone running the MCP Inspector where no keychain is available can either encrypt the secrets file or avoid writing secrets to disk at all. To keep them off disk, choose the in-memory store and accept re-entering them each session:

```bash
MCP_INSPECTOR_SECRET_STORE=memory mcp-inspector
```

To keep them across sessions, supply a generated key, bearing in mind that even an encrypted file on disk is a moderate risk. The key can be passed through `MCP_INSPECTOR_SECRET_KEY`, but the preferred variable is `MCP_INSPECTOR_SECRET_KEY_FILE`.